**Suppose someone types "never mind, check the web package" while my loop is parked waiting on a slow async tool. Do I let the wait run out first?**

No. Stop waiting as soon as the user sends a message. An async tool loop on the Claude Messages API waits in two places, and both need the interruption:

- **In a hold**, where Claude called only `wait` while a call was running and the loop left that wait call unanswered.
- **After Claude ends its turn** with a call still running.

Anthropic's Python example can wait up to 600 seconds in the first and 30 minutes in the second, and it takes no further user input. The guidance titled "Answer a wait call" and "Continue after Claude ends its turn" says what to send in each case.